Oksana's dashboard code lives on a remote build machine, so she works on it through an SSH session in the Code tab of Claude Desktop. She asks Claude to open the dashboard and check the new layout, as it does for her laptop projects, and it doesn't happen.

This is a limit of SSH sessions. Claude doesn't have the tools of the Browser pane, Desktop's built-in browser, so it can neither open her app in the pane nor auto-verify its changes. The pane's **Dev servers** menu is unavailable too, as are any preview servers she has configured.

Oksana can still look at the dashboard herself in two steps. First she starts the app's server on the remote machine, and then she forwards that server's port to her own computer.